Taking a service account out of a workspace is a DELETE on /v1/organizations/workspaces/{workspace_id}/service_accounts/{service_account_id}. The Anthropic Go SDK (anthropic-sdk-go) does it with `client.Organization.Workspaces.ServiceAccounts.Remove` and `anthropic.OrganizationWorkspaceServiceAccountRemoveParams`, giving back `*anthropic.OrganizationWorkspaceServiceAccountRemoveResponse`. Reading the entry is a GET through `.Get` with `anthropic.OrganizationWorkspaceServiceAccountGetParams`, and changing it is a POST through `.Update` with `anthropic.OrganizationWorkspaceServiceAccountUpdateParams`; those two give back `*anthropic.ServiceAccountWorkspaceMember`. The string after the context is always the service account ID, never the workspace ID.

```go
removed, err := client.Organization.Workspaces.ServiceAccounts.Remove(ctx, serviceAccountID, body)
entry, err := client.Organization.Workspaces.ServiceAccounts.Get(ctx, serviceAccountID, query)
updated, err := client.Organization.Workspaces.ServiceAccounts.Update(ctx, serviceAccountID, params)
```